**The slash (`/`) in the MCP course's example CLI**

In the example command-line interface (CLI) of Claude Academy's Introduction to Model Context Protocol course, typing a slash (`/`) displays the prompts available from the MCP server as commands. This works once the client's prompt functionality has been implemented. Choosing a prompt such as "format" leads the CLI to ask which of the available documents to use, producing an entry like `/format plan.md`.